Some services expect more than one header, such as a token plus an account identifier, and a single `bearer` credential in a Claude Tag Bundle can hold up to 16. It needs at least one. Keep every header name within 128 bytes and every header value within 8,192 bytes. Otherwise the Claude Tag API (beta, Claude Enterprise organizations only) responds with a `400` that carries no error code. These limits apply to the `headers` list in `auth` and to the `name` and `value` of each entry.